# Weak evidence and what `modernize-verify` requires instead

The README of the Code Modernization plugin for Claude Code argues that modernization tends to fail without anyone noticing, because new code can pass the tests that exist and still diverge on inputs nobody considered. Its command `modernize-verify <name>`, meant to run after a build and ideally in a fresh session, redoes the work and accepts only evidence a script can check, not the model's opinion or the build's notes.

| Weak evidence | What the plugin requires |
| --- | --- |
| A test count typed in by the command | Build output is deleted, the whole suite reruns from clean, and counts are taken from the runner's result files or a saved log. |
| A run with zero or skipped tests | It is treated as a failure. |
| Cases the model picked | At least ten newly invented inputs are compared between old and new: boundaries, empty, huge, unusual order, plus malformed records if the user asked for exact behavior, quirks included. |
| Tests that would pass regardless | A canary, meaning a deliberate one-line break, must turn tests red. |
| A comparison that misses changes | One byte of an output is altered to check the comparison itself. |
| A critical rule mentioned in a test | Each P0 (critical) business rule must be named by a test that executed and passed. A rule named only by a skipped or pending test shows as "named, not run". |
| An assurance that legacy code was left alone | File times are checked, without running anything inside the analyzed tree. |

One further case concerns test folders: a folder of tests with no code of its own is listed as tooling and receives no verdict.